The sandbox boundary around vault credentials in Claude Managed Agents (beta) is deliberate: secrets stored in a vault, Anthropic's managed credential store, are never placed in the sandbox. Code that runs there cannot read them, and that includes code the agent wrote under prompt injection. There is one exception. A service can send the secret back, for example an endpoint that echoes request headers, and responses arrive in the sandbox unredacted. For that reason, allow only hosts you trust.